Asking whether AI can be trusted seems to invite a one-word reply, either "yes" or "no". One 5-minute Claude Academy video asks viewers to drop that two-option framing and adopt a more nuanced one, illustrated by how differently people treat a doctor's advice about carrots and about surgery. That reframing is the request made by the tutorial titled "Can you trust what AI tells you?"